One check on the subject string feels thin to the maintainer of a knitting-pattern shop. She would like Anthropic to verify the repository's owner as a separate condition before a GitHub Actions run can call the Claude API, and she has started sketching a home-made gate in the workflow.

A federation rule in Workload Identity Federation (WIF) can hold that condition itself. The rule's `match` object accepts a `claims` object, which constrains fields of GitHub's identity token beyond `sub`. It sits alongside `subject_prefix` and `audience`:

```json
"match": {
  "subject_prefix": "repo:your-org/your-repo:ref:refs/heads/main",
  "audience": "https://api.anthropic.com",
  "claims": {
    "repository_owner": "your-org"
  }
}
```

Here `repository_owner` is the extra constraint she wanted. The token's `ref` claim can be constrained through the same object, written `claims.ref`. That constraint is the one to add if `subject_prefix` is ever loosened to `repo:your-org/your-repo:*` to cover multiple event types.